Benchmarking a company against its peers on operating metrics, valuation multiples and summary statistics, at what the command file calls institutional grade, is the job of one slash command in Anthropic's anthropics/financial-services repository on GitHub. The user passes it a company name or a ticker, which the file declares as `argument-hint: "[company name or ticker]"`. That command is `/comps`, short for comparable company analysis, and its definition sits in the financial-analysis vertical plugin at `plugins/vertical-plugins/financial-analysis/commands/comps.md`.